The breakdown-diagnosis skill in Anthropic's Claude for Manufacturing plugin proposes a PM (preventive maintenance) plan adjustment once a diagnosis lands. It drafts, for the maintenance planner, a specific interval or procedure change for that asset and that failure mode. Without the current PM plan the step remains, but it degrades to a recommendation that first asks what today's interval is. The skill treats closing this loop as the reactive-to-proactive step and as core behaviour, not an extra.